`/corporate-legal:matter-workspace close <slug>` archives a matter in the corporate-legal plugin of Anthropic's claude-for-legal repository. It begins by confirming that the folder `matters/<slug>/` exists. It then appends a "Closed" entry carrying today's date to `matters/<slug>/history.md`, the matter's event log, and moves the folder to `matters/_archived/<slug>/`. One further step applies only if the matter being closed was the active one: the `Active matter:` line in the practice-level CLAUDE.md is set to `none — practice-level context only`.